**`rtcRef` in TestDino's manual-run tools**

`rtcRef` is the parameter that points to a test case inside a manual execution run in TestDino. The `testdino-manual-runs` skill, part of the TestDino plugin, lists three values that it can hold:

- the run test case row ID
- a case key like `TC-156`
- the underlying test case ID

The case key is the form used in the skill's sample requests, for example "assign TC-156 in RUN-12 to alice@example.com".